Teaching AI Fluency, Claude Academy's educator-focused course on teaching and assessing AI fluency, covers the foundational AI Fluency concepts only lightly. For a deeper understanding, participants should complete the earlier course, AI Fluency: Framework & Foundations, before they begin. Teaching AI Fluency then builds on the 4D AI Fluency Framework with strategies for assessment and assignment design.